**Q: I want to fetch my organization with Anthropic's TypeScript SDK, but I don't have the organization ID handy. Do I need to find it first and pass it in?**

You don't pass an ID. The beta method `client.beta.organization.retrieve()` takes no arguments, neither an ID nor a params object.

```ts
const org = await client.beta.organization.retrieve();
```

The SDK sends GET /v1/organizations/me, a fixed path with `me` at the end and no ID placeholder, and returns a `BetaOrganization`. Note the naming difference when you type the call: the SDK property is the singular `organization`, while the URL uses the plural `organizations`.